Claude Mythos 5.1 and Claude Opus 5.5 were the two models named in an Anthropic webinar agenda that promised to explain which use cases the Cyber Verification Program (CVP), a program for verified security teams, includes on them. The same agenda listed how admins can apply access, recommended practices from Anthropic's Applied AI team, and how to get verified for the access type that best fits one's security work. It belonged to "Inside the Cyber Verification Program: Tiers, Migration, and Best Practices," set for October 14, 2026.